The "Projected total" is a figure displayed on the Billing page of an organization on a Claude Team plan. It is not inclusive of taxes, so any applicable taxes are outside the number shown. Tax handling for the Team plan varies by region, as do pricing and currency, and claude.ai/upgrade lists current pricing for a customer's location.